**Q: To keep thread counts predictable, I plan to create one fixed pool and hand it to my Claude Java client for both stream handling and async callbacks. Good idea?**

Half of it is. The Anthropic Java SDK does let you set the executor for async stream handlers once for the whole client, with the builder's `streamHandlerExecutor` method:

```java
AnthropicClient client = AnthropicOkHttpClient.builder()
    .fromEnv()
    .streamHandlerExecutor(Executors.newFixedThreadPool(4))
    .build();
```

Sharing the pool is the part to drop. Don't pass that same bounded executor to `completionExecutor`, which sets the executor that starts async requests and processes their responses. Every async stream occupies a `streamHandlerExecutor` thread until the stream ends. With a shared fixed pool, a few open streams could take all the threads and delay every other async call.